A theater's box-office agent wants to refund a block of forty tickets, so an approval dialog opens on both the house manager's laptop and the treasurer's phone. The treasurer taps approve. The developer wonders which answer counts and whether the laptop dialog will hang forever.

In the TypeScript reference custom tool loop for Claude Managed Agents (`@anthropic-ai/sdk` 1.19.0 or later), the first processed `user.tool_confirmation` event for a call is the decision, whoever sent it. An allow also ends a prompt that is still open, so the manager's dialog is no longer awaited.

```typescript
{ type: "user.tool_confirmation", tool_use_id: call.id, result: "allow" }
```

Because the sender is not considered, a script that can use an API key, a Claude API access token or a self-hosted worker's cloud credentials can approve its own call. Keep those credentials out of any script's reach.